A regional airline contracts directly with a crew-scheduling copilot, and its name turns up in Anthropic's file of qualifying companies. The project lead closes the onboarding ticket with the note "already cleared."

The ticket should be reopened. A match on the Enterprise Frontier Safeguards (EFS) eligibility list makes a customer with a direct agreement eligible, and the airline has nothing to complete with Anthropic. Being listed is still short of EFS approval, and two steps remain on the vendor's side.

First, the vendor creates the airline's user profile and marks it as eligible, through the Claude API or by turning on **EFS eligible** in the Claude Console. Second, it waits for Anthropic's decision, which usually comes within seconds and can be a decline. The result appears in `programs.efs.status` on the profile.